**Q: We run a monthly Zoom webinar and I want a follow-up report: who came, who didn't, what people asked and how the polls went. I believe the ordinary webinar read scope covers that after-the-event data too. Right?**

A: Yes. According to the classic OAuth scopes reference in the partner-built Zoom plugin in Anthropic's knowledge-work-plugins repository, the classic scopes `webinar:read` and `webinar:read:admin` both include five APIs for attendance and past webinars. List webinar participants and Get webinar absentees cover attendance. List Q&As of a past webinar covers questions, and List past webinar poll results covers poll outcomes. The fifth is List past webinar instances. The plain scope is described as "View your webinars" and the admin scope as "View all user Webinars".